**Need a stopgap for rejected thinking blocks, and its downsides**

*Claude Mythos 5.2 on the Claude API keeps answering that a thinking block "is bound to a different conversation". The real fix is a week away. What can I ship today?*

Tell the API to discard thinking blocks that fail the prefix check, preserved thinking's test that the content before each block is unchanged. Send the beta header `anthropic-beta: thinking-binding-controls-2026-08-01` along with:

```json
{
  "thinking": {
    "type": "adaptive",
    "block_binding": {
      "prefix_mismatch_behavior": "drop_block"
    }
  }
}
```

Include both on every later request in the conversation. The errors stop, though costs can rise, and output quality and latency can be affected. Skip this route if the change was removing a secret, personal data or injected text, or if your requests turn thinking off. Those cases call for removing the thinking by hand.